**Q: My company builds a product on Claude Platform, and a client asked whether their Enterprise Frontier Safeguards storage could sit in their cloud account instead of ours. Is that supported, and roughly how does it go?**

It's supported. With Enterprise Frontier Safeguards (EFS), a customer of your platform can hold the bucket in their own Amazon S3 or Google Cloud Storage account. The work is shared. You register the bucket, your customer creates it along with any encryption key, and you then link a workspace to that customer. Set the customer's user profile when you connect the bucket, because it can't be added later. During the beta, talk to your Anthropic account team before you attach the bucket or register their key.